The prompt caching read price on Claude Platform is a percentage of each model's base input price, and the percentage varies by model. It is 2.5% on Claude Fable 5.2, Claude Mythos 5.2, Claude Fable 5.1 and Claude Mythos 5.1. It is 5% on Claude Opus 5.6, Claude Opus 5.5, Claude Sonnet 5.6 and Claude Sonnet 5.5. Other models charge 10%. On Claude Mythos 5.2, 2.5% of the $8 input price works out to $0.20 per million tokens.